**A script that waits for someone who isn't there**

Yuki, a data engineer, has a scheduled task in Claude Desktop on 3P that starts overnight. When the company's token script has no usable cached token, it asks for a device code and sits waiting, though nobody is at the keyboard.

The script is a credential helper, the executable that prints the inference token, and it should read the `CLAUDE_HELPER_CONTEXT` variable that Claude Desktop sets on each run. For any value other than `interactive`, a well-behaved helper attempts its silent path, such as a cached token or a refresh-token grant. When that fails, it exits non-zero rather than block on user input. Below, `silent_token` and `browser_sign_in` stand for Yuki's own functions:

```sh
if [ "$CLAUDE_HELPER_CONTEXT" = "interactive" ]; then
  browser_sign_in
else
  silent_token || exit 1
fi
```

Claude Desktop treats a non-zero exit as a refresh failure and shows the failure to the user.